**Q: I'm new to AI tools in my practice. If I use Claude for Financial Advisors, who is actually giving the advice, me or Claude?**

You are. The README for Anthropic's Claude for Financial Advisors plugin splits the work into two roles. Claude gathers, organizes, summarizes, compares and presents information. The advisor exercises judgment, makes the recommendation and gives the advice. The README also states what the plugin is for: "Educational and operational support for advisors; not investment, legal, or tax advice." The rebalance plan drafted by the plugin's `/portfolio-rebalance-review` skill follows this pattern, since it is written for the advisor to evaluate.